An advisor starts a review on a Monday morning, and the custodian connection, though set up, returns no positions for the household. He has seen the workflow continue past missing tools before and wonders whether it will do the same here.

The portfolio-rebalance-review skill in Anthropic's Claude for Financial Advisors plugin treats this case differently. Its general rule for missing sources is to keep going: Claude names the relevant systems that aren't connected, makes a one-line offer to connect one, and carries on with the best pass the connected systems allow.

When a connected system can't return holdings, the skill tells Claude to ask the advisor and stop. Among missing sources, this is the one exception to carrying on with the best pass available. The advisor should expect a question from Claude and a review that stops at that point.